A platform engineer at a university system inherits a key for reading plugin data, along with a note saying that the key does not belong to any single organization. She copies a colleague's lookup command, which has nothing after the plugin ID, and wonders whether it suits her key as it stands.

It needs one addition. On the Get Plugin endpoint of the Claude Plugins API, `GET /v1/organizations/plugins/{plugin_id}`, the `organization_id` query parameter is optional in general, but a key with no organization of its own must always pass it. The value is an organization's UUID or its `org_`-prefixed ID.

```bash
curl "https://api.anthropic.com/v1/organizations/plugins/$PLUGIN_ID?organization_id=$ORG_ID" \
    -H 'anthropic-version: 2026-10-21' \
    -H "Authorization: Bearer $ANTHROPIC_API_KEY"
```

She makes `ORG_ID` mandatory in her script. The Plugins API is available only to Claude Enterprise organizations, and not to those with HIPAA readiness enabled.